**Q: Is there an API call that shows which IP ranges my Anthropic organization allows, and whether the restriction is actually switched on?**

Yes. The Claude API has a Get IP Allowlist endpoint, `GET /v1/organizations/ip_allowlist`, and one call answers both parts of your question. The response lists the organization's allowed ranges and reports whether the allowlist is being enforced, so you can tell a list that is active from one that merely exists.

The endpoint is in beta, so each request has to carry the header `anthropic-beta: admin-ip-allowlist-2026-10-22`. It works for Claude Enterprise and Claude Console organizations that are enabled for the beta; organizations managed through a cloud provider can't use it.